**dot.: Pinned Comments on Work Built in Claude**

dot., written in lowercase with a trailing period, is a plugin in the Claude marketplace on claude.com. It appears there under the listing name "leaveadot", at https://claude.com/marketplace/plugins/leaveadot, and its one-line summary reads: "Get feedback on anything you build in Claude."

The central idea of dot. is the review link, a shareable link to a page on which other people can comment. According to the listing, a user who has built something in Claude says "add dot. feedback to my artifact", and Claude then creates the link. Anyone who has it can click anywhere on the page and leave a pinned comment, meaning a remark attached to the spot that was clicked. A reviewer who dislikes a heading, for example, clicks on that heading and writes the comment there.

Three steps are absent from this process, by the listing's own account: "No deploy, no signup for reviewers, no switching tabs." The builder does not have to deploy the work before asking for opinions. The people who review it do not have to sign up. Nobody collecting the feedback has to move to another tab. The signup claim is worded for reviewers specifically, so it describes the people who receive the link and leave comments on the page.